The request went through without an exception, but Amara, who automates reports for a community theatre, has no document to show for it. Her Python notebook prints "No files found in response". She is using Claude Skills (beta) through the Claude API, where a skill such as `xlsx`, `pptx` or `pdf` builds a document. The Claude Cookbook notebook "Introduction to Claude Skills" (October 2025) lists four checks for this case:

1. Confirm that the request includes the code execution tool, `{"type": "code_execution_20250825", "name": "code_execution"}`.
2. Look through the response content to verify that the skill was loaded.
3. Make sure the task actually requires creating a file.
4. Read the response text for error messages.

With `response` as the result of `client.beta.messages.create()`, this loop prints the text:

```python
for content in response.content:
    if content.type == "text":
        print(content.text)
```